# Decision guide: choosing the form of a Claude Code file permission rule

Claude Code permission rules allow, deny or ask about an action. Find your goal below.

**Should the rule cover a tool no matter which path it touches?** Write the tool name alone. For `Write`, `NotebookEdit`, `MultiEdit`, `Glob` and `Grep`, the bare name matches every use.

**Should it control searches of one folder?** Use `Read(docs/**)`, not `Grep(docs/**)` or `Glob(docs/**)`. Note the limit when it's an ask rule: you are prompted for a Grep or Glob call aimed at a matching path, but a search begun in a working directory above that folder can return matching files with no prompt.

**Do you need `*` or `**`?** These are gitignore wildcards. Choose `*` for text inside one path segment, at any position in the pattern. Choose `**` to cross directory boundaries. Don't count on `*` to keep a rule shallow, because a matched directory brings its contents along: `Edit(src/*)` takes in `src/deep/` and `src/deep/a.ts`.

**Are you naming a Windows drive?** Write the path in POSIX form, since Claude Code normalizes `C:\Users\alice` to `/c/Users/alice` before matching. Use `//c/**/.env` for `.env` files anywhere on drive C, or `//**/.env` for every drive.

**Should one rule follow you into each worktree?** Use a single-slash pattern such as `Edit(/src/**)` in `.claude/settings.local.json`, the local settings file. Although that file is stored at the repository root, its rules anchor at the session's primary working directory, so a worktree session matches the `src/` directory of that worktree.